**Test plan for an internal Admin API wrapper**

Our wrapper library serves one Claude Console (Claude Platform) organization and one Claude Enterprise (claude.ai) organization. The Admin API is the same for both, but the two use different Admin API keys and reach different subsets of endpoints. These cases check the wrapper's own guard logic before any request leaves.

**Suite A: shared features.** With either organization configured, the wrapper permits member and invite calls (identical endpoints for both types), IP allowlist calls (flagged as beta) and the Usage and Cost Analytics API.

**Suite B: Console exclusions.** Configured for Claude Console, the wrapper refuses groups, custom roles, plugins, project tags, Claude Tag, Claude Academy enrollments and spend limits, all of which are limited to Claude Enterprise. Under the Enterprise configuration, project tags and Claude Tag are flagged as beta.

**Suite C: scopes on an Enterprise Admin API key.** A scope is a permission on the key, and each request needs a matching one.

| Key scope | Request | Expected |
| --- | --- | --- |
| `write:rbac_groups` | `POST /v1/organizations/rbac_groups` (create) | Allow |
| `write:rbac_groups` | `POST` (rename) or `DELETE` on `/v1/organizations/rbac_groups/{rbac_group_id}` | Allow |
| `read:rbac_groups` | `GET` groups and their attached custom roles | Allow |
| `read:rbac_groups` | Delete a group | Refuse |
| `read:members` | `GET /v1/organizations/rbac_roles` | Allow |
| `read:members` | `GET /v1/organizations/rbac_roles/{rbac_role_id}` | Allow |
| `read:members` | `GET /v1/organizations/rbac_roles/{rbac_role_id}/permissions` | Allow |
| `read:members` | Member or invite `POST` or `DELETE` | Refuse; needs `write:members` |
| `read:org_audit` | Any user management `GET` | Allow |
| `read:org_audit` | Any write | Refuse; read-only scope |